**Viewing full tool output, moving through menus and checking status**

Seeing the whole output of a long tool result in Claude Code took a press of ctrl+r from version 0.2.54 (April 2, 2025). Moving through menus faster was possible with the vim-style keys j/k or the bash/emacs shortcuts Ctrl+n/p from version 0.2.61, dated the same day. System and account status moved on May 8, 2025, when version 0.2.105 placed it under the `/status` command.